When a user asks Claude to configure monitoring thresholds in Better Stack, to put alerts on charts or to set up alerting, the Better Stack plugin in the Claude marketplace has a guide intended for that moment. The guide covers both creating chart alerts and managing them, and the skill that holds it is named `chart-alerts`.